A system card is where Anthropic sets down the safety evaluations and deployment decisions for Claude Sonnet 5.6 (`claude-sonnet-5-6`). This one is hosted on anthropic.com at https://www.anthropic.com/document/claude-opus-5-6-sonnet-5-6-system-card, an address that carries the names of both Claude Opus 5.6 and Claude Sonnet 5.6. It is a separate document from the model's launch announcement and from its migration guide, which deals with moving code from an earlier model.